**Moving manual hours to training and customer-facing work**

Redirecting manual hours toward training and work with customers was the goal behind a Claude rollout at a retail services company with 60,000 frontline teammates. An enterprise AI diagnostic came first, in Q1 2026. Workforce operations, finance and corporate communications were the functions where deployment then began. The product was Claude Enterprise, and the company, as Anthropic's customer case study reports, was Advantage Solutions.